**The customer access token inside an agent sandbox**

The customer access token in Linked billing is an OAuth credential that can bill only the one customer it was issued for. Linked billing belongs to Claude Platform OAuth, a Beta Service. When an agent works for a single customer in a sandbox, this access token is the only one of the customer's two tokens that goes inside. The refresh token, which is exchanged for new token pairs, never enters the sandbox. Your back end performs each refresh and sends the new access token in. Read section 4.1(b) of Anthropic's Linked Billing Beta Terms before you run an agent in this way.